Names like `constructor`, `toString` and `valueOf` cannot be used for a Claude Code plugin marketplace, since they are members present on every JavaScript object and Claude Code reserves them. An attempt to add a marketplace whose `marketplace.json` carries such a `name` registers nothing. Recovery takes a new `name` from the marketplace's owner followed by a fresh add. Versions earlier than v2.1.296 surfaced only an internal error for this case, whereas v2.1.296 and later report `Cannot add marketplace "<name>": Claude Code reserves this name and cannot register a marketplace under it`.